**/portco-financials-and-kpis-review**

`/portco-financials-and-kpis-review` is a command included in the Carta Investors plugin on the Claude marketplace. It opens a financials extraction session for review and publishes it. The command acts as a deterministic entry into the review route of the `carta-portco-financials-and-kpis` skill.

```
/portco-financials-and-kpis-review
```